**The 144-column and 110-column thresholds for mod panes in Claude Code**

A terminal narrower than 144 columns won't show a pane that a Claude Code mod opens on its own initiative, and the threshold falls to 110 columns for a pane the user has already opened once. Claude Code applies these widths so that small screens aren't taken over by panes nobody asked for. A command or button press from the user has no minimum width. The thresholds apply to `$.ui.open` calls that come from sources like a timer or this JavaScript hook:

```javascript
on('turn.start', async ($, e, next) => {
  await $.ui.open({ id: 'hello-tabs' })
  return next(e)
})
```